To let the model in a Messages API request get strategic guidance from a more capable model, a developer places an entry in the request's `tools` whose `model` field names the advisor. That entry accepts caching options along with `max_tokens` and `max_uses`. Requests also need the `advisor-tool-2026-03-01` beta header, since the feature is in beta. The entry is the advisor tool, and its type is `advisor_20260301`.